**From raw records to a management slide: reading Claude Code metrics correctly**

Data exported from the Claude Code Analytics API, part of the Admin API, often ends up in front of management, either on an executive dashboard or as evidence for justifying and expanding Claude Code adoption. Two groups of metrics tend to carry such a slide, and both depend on understanding what a record is.

The first group describes developer productivity. It counts Claude Code sessions, lines of code added and removed, and the commits and pull requests that were created using Claude Code. The second group describes tool usage: the rates at which actions of the Edit, MultiEdit, Write and NotebookEdit tools are accepted or rejected.

All of these are reported per actor, and an actor may be an API key as well as a user. A slide headed "developers" should therefore not count every actor as a person.

Counting records as people is a second error. For a given day, an actor gets one record for each combination of `terminal_type`, `customer_type`, `subscription_type` and `is_remote` values. Suppose one user worked in two different terminals, with the other three values the same. The response holds two records for that user. If they show 4 and 2 commits, the user's figure for the day is 6, found by adding the records together.

The same split is useful when kept. Grouping by `is_remote` before summing lets the slide compare remote Claude Code sessions with local ones, and grouping by `terminal_type` shows where the work took place.